A solo developer is making a travel-planning agent that looks up ferry timetables on operators' websites. He has blocked out two weeks to write the code that clicks, types and reads pages on Claude's behalf.

That code is called a driver in the browser and computer toolsets of the Anthropic Python and TypeScript SDKs, which are in beta. The recommended first move is to take a driver that a provider already publishes, because an agent then needs only a few lines of code. Browser Use, Browserbase and E2B publish drivers for the browser toolset, while Daytona and E2B publish them for the computer toolset. He should set one up as its provider's docs describe.

Building a driver himself is the advanced route, meant for when no provider's driver fits. In that case he would use a browser automation library such as Playwright.